**Q: Has Caylent's Claude-based migration tool handled Oracle, and how much time did it save?**

Yes. Caylent Accelerate, the agentic delivery system that the AWS cloud consultancy Caylent built on the Claude Agent SDK, migrated 257 Oracle objects for a software asset management company. Anthropic's case study on Caylent reports that the job had been scoped at roughly 1,486 hours and that Accelerate finished it in about 268 hours. That was an 82% cut, which the case study values at $202,000 in savings. The case study identifies the customer only by its line of business, and both hour counts are given as approximate.